Comparing today's access records with yesterday's by eye has become a chore for the operations developer at a dance-studio scheduling app. He looks for rows that moved, changed or showed up twice.

`axt-verify`, Anthropic's verifier for the Access Transparency transparency log (beta), performs these comparisons and exits with status `1`, a verification failure, when it finds:

- an event inside the run's window (a 7-day overlap unless `--overlap` changes it) served with different leaf bytes (its log entry), a different index, or no index where an earlier run recorded one;
- one activity `id` at two indices, or twice at one index with different content, within one run or one `events FILE` input;
- an inclusion proof returned for a `leaf_index` other than the one requested;
- an event still pending, meaning beyond the latest checkpoint, 24 hours after the run first saw it.